**What decides the workspace when Terraform runs on a token**

Start with the OAuth scopes. If the token carries `org:admin` and nothing else, the Anthropic Terraform provider treats it like an Admin API key: organization-level, with `workspace_id` not permitted in the block. With any other scope set, the credential type settles it. For a federation profile, the answer is the rule's workspace, or the `workspace_id` in the profile file when the rule spans several or all workspaces. For a login, it is the sign-in choice or, absent one, the organization's default workspace.